Tom is product counsel at a software company and owns a policy that a new rule has just outdated. A colleague forwards him the gap analysis. He scrolls through it looking for replacement wording to paste into the document and finds none.

That absence is intended. The analysis came from the policy-diff skill in the regulatory-legal plugin of Anthropic's claude-for-legal repository, and drafting policy updates is one of the things this skill does not do. Its job is to identify what needs updating. For each requirement matched to a policy, it quotes what the policy says, rates the gap, and fills in a "Change needed" line that must be specific: "add a paragraph on X" rather than "update the policy".

The writing itself belongs to policy-drafting or to a human. Tom can take the "Change needed" line as his brief and write the paragraph himself, or have policy-drafting draft it.